**Confirming that the client sees the server's tools**

A printed list containing tools like `read_doc_contents` and `edit_document`, each with a description and an input schema, shows that the Python client in Claude Academy's example project for Claude with Google Cloud's Vertex AI is working. Those tools are defined in the project's Model Context Protocol (MCP) server. The list should appear provided the testing harness in the client file, which connects to the server, has been set to call `list_tools()` and print what comes back. The command that launches this check is:

```
uv run mcp_client.py
```